A status report for a Claude Message Batches API job needs two things per request: which request it was, and how it ended. The ending is one of four, namely succeeded, errored, canceled or expired, and Java code tests each with `ifPresent`:

```java
String id = response.customId();
response.result().succeeded().ifPresent(r -> System.out.println("OK " + id));
response.result().errored().ifPresent(r -> System.out.println("ERROR " + id));
response.result().canceled().ifPresent(r -> System.out.println("CANCELED " + id));
response.result().expired().ifPresent(r -> System.out.println("EXPIRED " + id));
```

The `response` variable is the Anthropic Java SDK's `MessageBatchIndividualResponse`.